**Q: I'm fairly new to Claude Code and a bit nervous about what it does for me. Will it warn me if it's about to send my email address somewhere, or if a scheduled task gets hooked up to things I never picked?**

A: Claude Code 2.1.317 added a safeguard for each case. The first is a check on web and shell tool calls: before such a call sends your account email address to the network, Claude Code asks you. The second is in the `/schedule` command. When a new cloud scheduled task gets connectors that you did not ask for, `/schedule` shows a warning and explains how to remove them.